**Q: So we rolled out Claude for Outlook against our own cloud platform. It connects fine, but every single message fails. What might we have missed?**

Check which models are enabled. According to the `claude-for-msft-365-install` setup wizard, Claude for Outlook on a third-party platform supports only Claude Opus 4.7 and later and Claude Sonnet 5 and later. With only older models enabled, the add-in connects and then fails on every message, which matches what you describe. The wizard has Claude confirm one of the supported models in its Step 6. Keep in mind too that Outlook uses a separate manifest from the one for Excel, Word and PowerPoint, and it has extra prerequisites.